`scope` is an optional field in the `managedMcpServers` entry for the local Microsoft 365 connector in Claude Desktop on 3P. It lists the delegated Microsoft Graph scopes that the connector requests in place of its default read set. The value is a single string with spaces between the scopes; an entry containing a `scopes` array is rejected by the app.

```json
{
  "name": "Microsoft 365",
  "server": "microsoft365",
  "tenantId": "DIRECTORY_TENANT_ID",
  "clientId": "APPLICATION_CLIENT_ID",
  "scope": "User.Read Mail.Read Calendars.Read offline_access"
}
```